`cold-call-prep`, a skill in the Law Student plugin of Anthropic's claude-for-legal repository, has a rule for drill answers that are right but sloppy: Claude is told not to let them slide. The instruction is to ask the student for an explanation, and the skill supplies sample wording: "You got there, but explain — why does the court's reasoning support that?" The skill handles this case separately from an answer that is right and well-reasoned, which Claude acknowledges before moving on.